**RFC 6749 error codes for expired refresh tokens**

RFC 6749-compliant error codes are what an OAuth authorization server should return when a refresh token expires for an MCP (Model Context Protocol) server used as a Claude connector. Using them is the way to avoid refresh failures. Such failures are among the most common causes of the Claude error "Authorization with the MCP server failed," which usually appears after the OAuth flow has started.